**Q: Some developers get `Claude Code may not be enabled for your organization` after a 403 while loading managed settings. I assume our Claude apps gateway's settings endpoint is rejecting their accounts?**

It isn't, because the gateway's own settings route never returns 403. The 403 on `/managed/settings` comes either from the gateway's `access_control` IP checks or from a proxy or web application firewall (WAF) in front of the gateway. The message can appear at startup or at `/login`, and the developer remains signed in.

Search the gateway's audit log for `access.denied` around the time of the failure, since an IP-check denial is recorded under that name along with its reason. Correct the `access_control` lists or the front end, then ask the developer to start `claude` again.